For Anthropic to separate a problem with one end customer from the rest of a platform's customers on Amazon Bedrock, it needs to know which end customer is involved. Under Enterprise Frontier Safeguards (EFS), the object that supplies this identity is the user profile. With two end customers, A and B, the platform holds two user profiles in its Anthropic organization, each linked to that customer's own Bedrock project in the platform's AWS account.